**Q: I've optimized retail funnels for years, and pushing conversion usually raises returns. How does Netomi's ADX handle goals that conflict?**

Justin Wexler, President of Netomi, says its Agentic Digital Experience (ADX) product uses multi-objective optimization as a visit unfolds. It weighs the chance of an immediate purchase against that purchase's effect on returns, customer satisfaction and the longer-term relationship. He illustrated this with a hypothetical retailer that wants more repeat purchases without more returns or lower satisfaction. A returning customer might be shown an easy way to reorder something they buy regularly, while a person who had just bought that product wouldn't be prompted to buy it again.